**`hybrid-organization-lock.json` and moving to a new organization**

`~/.claude/state/hybrid-organization-lock.json` is a file in the developer's user account. Deleting it makes Claude Code in the terminal accept a new organization's Enterprise Admin Console commands sooner after a company moves developers, since computers can otherwise keep accepting the earlier organization's commands for up to 30 days. The alternative is to name the new organization in `forceLoginOrgUUID` in the computer's managed settings. On a computer that also runs Claude Desktop on the provider, this line goes next to it:

```json
"parentSettingsBehavior": "merge"
```

Either change applies the next time Claude Code starts.